**"Record v1beta1 as the only stored version"**

This step of the self-hosted Claude Managed Agents sandbox move on GKE patches the status of four Agent Sandbox custom resource definitions. Run it a single time per cluster, and only after every object is stored as `v1beta1`, which Kubernetes doesn't check. Without it, later GKE versions refuse new sandboxes.

```bash
kubectl patch crd sandboxes.agents.x-k8s.io --subresource=status \
  --type=merge -p '{"status":{"storedVersions":["v1beta1"]}}'
kubectl patch crd sandboxclaims.extensions.agents.x-k8s.io --subresource=status \
  --type=merge -p '{"status":{"storedVersions":["v1beta1"]}}'
kubectl patch crd sandboxtemplates.extensions.agents.x-k8s.io --subresource=status \
  --type=merge -p '{"status":{"storedVersions":["v1beta1"]}}'
kubectl patch crd sandboxwarmpools.extensions.agents.x-k8s.io --subresource=status \
  --type=merge -p '{"status":{"storedVersions":["v1beta1"]}}'
```